Someone working in the new version of projects (beta) in Claude who wants to see the code that Claude ran with Claude Science, or to have Claude check that work, starts from the thread's menu. The next selection is **Claude Science**, or **More**. From there, the code view is under **Notebook** and the Reviewer is under **Review**.